**Client configuration changes in Anthropic's TypeScript SDK, May to June 2025**

Base URLs that are specific to an endpoint became supported in the client of Anthropic's TypeScript SDK on 2025-06-24, with release 0.55.0. Some six weeks earlier, on 2025-05-09, release 0.50.0 had brought web search to the API along with a new client helper. That helper is named `withOptions`.